An account executive at a staffing agency knows her emails land better when they mention something happening at the prospect's company right now. Checking news and job postings for every name on her list takes more hours than she has.

Apollo's sales engagement platform does this through signal aggregation, as described in Anthropic's customer story about Apollo. A signal is a piece of outside information about a prospect, such as recent news, company events or hiring patterns. External tools pull those signals, and Claude combines them with data from Apollo's own database so that messages reference timely, relevant information. Tyler Phillips, Apollo's AI Product Lead, explained: "We use external tools to pull signals and our internal data, then Claude aggregates them to generate messages in your tone and voice, relevant to the target persona." He called it "our intelligent aggregation model."